`GET /v1/vaults/{vault_id}` is the Retrieve a Vault endpoint of the Claude API, and it is in beta. It fetches one vault, chosen by the ID placed at the end of the path. A vault is a Claude Managed Agents object that stores credentials for agents to use during sessions. The HTTP method is GET, and the response describes the single vault whose ID was requested.